**Moving my agent to Claude Managed Agents. Which setting keeps it reasoning after each tool result?**

You don't need one. In Managed Agents, interleaved thinking is always on. The term refers to thinking that happens between tool calls, where Claude can reason about a result before it makes the next call or answers. It is part of adaptive thinking, and Managed Agents sets adaptive thinking for you, so interleaving comes along with it.

The Messages API describes the same feature a little differently: there it is on by default, also as part of adaptive thinking. "Always on" doesn't mean that a thinking step follows every single result. Under adaptive thinking, a model such as Claude Opus 5.6 determines when a result needs more thought.